Before her team integrated with an unfamiliar lending program on Optimism, Amara, a security reviewer, wanted to read its code, see which functions it exposes, and learn who put it on the chain.

Such a program is a smart contract, and the Etherscan connector for Claude can answer all three questions. With it, Claude can read verified smart-contract source code and ABIs; an ABI (application binary interface) describes how to call a contract. Claude can also find a contract's creator and its creation transaction. The tools are `get_contract_source` for the code, `get_contract_abi` for the interface and `get_contract_creation` for the creator and creation transaction. Amara can give Claude the contract address and ask for each. The source and ABI reading applies to verified contracts, as the Claude marketplace listing words it.